**Q: I switched a public Slack channel to private. I figure whatever Claude noted from it is now locked to that channel?**

Only partly. Claude Tag keeps channel notes and also workspace notes, which it saves from public channels. The channel's own notes stay with the channel after it becomes private. Workspace notes that Claude saved from it while it was public stay shared, so the switch doesn't pull them back.

Making a public channel private deletes no Claude Tag data. Claude archives the channel's earlier sessions, which means it stops using them while their transcripts are kept, and it continues responding in the channel. Workspace notes stay until you delete them or disconnect the workspace.